The `path` argument of `save_to` decides where the Anthropic Rust SDK writes a file that Claude created and that was fetched through the Files API. Anything already stored at that location is overwritten.

```rust
client.files().download(file_id).await?.save_to(path).await?
```

Because of that overwrite, `path` should be a destination that the developer picks. The downloaded file's own name should not be used as the destination, since a local file with the same name would be replaced.